One chained command swaps in your own new certificate authority (CA) on a Docker Compose install of a Claude Enterprise MCP tunnel and then runs setup. Use the deployment directory (the first host, if hosts were added), with `/path/to` replaced by the folder of the new CA:

```bash
sudo install -m 0400 -o 65532 -g 65532 /path/to/ca.crt /path/to/ca.key data/own-ca/ &&
  docker compose run --rm -T setup
```

Because the old files are replaced, save the old `ca.crt` and `ca.key` in your secrets manager ahead of the first run only, and retain them until the old CA's revocation in case you go back. Read the old certificate with `sudo cat data/own-ca/ca.crt`.